**Commands in the clusters, clicks in the settings**

Running commands in every cluster and host belongs to one person during a Claude Enterprise MCP tunnel compromise, and archiving belongs to another, with both starting together. The first saves logs, then proceeds further only where a tunnel is archived, apart from the check of each tunnel, and covers all steps that don't name the Owner. That is the engineer who runs the stack. The second, who archives and performs the Owner-named steps, is an Owner or Primary Owner.